`limit` is an optional query parameter on List Session Thread Events (`GET /v1/sessions/{session_id}/threads/{thread_id}/events`), the beta Claude API endpoint that lists a Managed Agents thread's events. It is a number in int32 format, and its maximum allowed value is 1000. Because the parameter is optional, a request to list a thread's events is valid without it.